# What the initiating-coverage Skill Produces

An initiation report is the research document written when a firm covers a company for the first time. Anthropic's GitHub repository anthropics/financial-services includes a skill for this job, named `initiating-coverage`, inside its equity-research vertical plugin. A skill here is a file of instructions that tells Claude how to carry out a particular kind of work. This one describes its purpose as creating institutional-quality equity research initiation reports.

The work is divided into five tasks:

1. Company research
2. Financial modeling
3. Valuation analysis
4. Chart generation
5. Final report assembly

The finished product comes out of Task 5, Report Assembly. That task needs the outputs of all four earlier tasks and delivers a report of 30-50 pages as a .docx file. According to the skill, its reports follow institutional standards, which it identifies as "JPMorgan, Goldman Sachs, Morgan Stanley format". Times New Roman is the default font throughout all documents, and it gives way only when the user specifies something else.

The five tasks do not run as one continuous job. In capital letters, the skill declares that it "OPERATES IN SINGLE-TASK MODE ONLY." Claude is instructed to carry out exactly one task for each user request, hand over the outputs, confirm that the task is complete and then stop. The next task begins only after the user explicitly asks for it, and chaining tasks together automatically is forbidden. A complete report therefore takes five separate requests.

The repository's README states that nothing in it constitutes investment, legal, tax or accounting advice, and that its agents draft analyst work product for review by a qualified professional.